Small nonprofit teams get stretched by operational work across fundraising, marketing and hiring, and Anthropic said it had a new plugin to take on that work. The skills the plugin brings go to every nonprofit organization that is verified. Anthropic called it the Claude for Nonprofits plugin and announced it on Oct 26, 2026, in an article titled "Expanding Claude for Nonprofits."